**What's the minimum I have to provide when describing my MCP client or server software, and what else can I add?**

The `Implementation` interface in Model Context Protocol (MCP) schema version 2026-07-28 describes an MCP implementation, and only two of its fields are required. Both are strings: `name`, and `version`, which is the version of this implementation. A minimal object looks like this:

```json
{
  "name": "ExampleServer",
  "version": "1.0.0"
}
```

Four more fields are optional. `icons` is an array of `Icon` objects, `title` is a human-readable name for UI contexts, `description` explains what the implementation does, and `websiteUrl` is the URL of the implementation's website. Note that `version` holds your software's version, such as "1.0.0", and not the protocol version.